**Porting a computer use agent, platform by platform**

On the Claude API, Claude Platform on AWS, Google Cloud and Microsoft Foundry, Claude Fable 5.2 responds to the older `computer_20251124` tool with a 400 error. Amazon Bedrock alone is exempt from that error. A computer use agent running on any of the affected platforms needs both a new declaration and a reworked agent loop that handles a toolset. The name to declare is `computer_toolset_20260801`.